**What should I read after setting up the ClinicalTrials.gov connector for protocol work?**

*I've got Claude pulling endpoints and eligibility criteria from the registry. Is there anything else from Anthropic aimed at trial protocols?*

There is a Clinical Trial Protocol skill for Claude. The Claude Academy tutorial on the ClinicalTrials.gov connector recommends it as a related resource, directly after its examples on protocol design and endpoint benchmarking. The guide to look for is titled "How to use the Clinical Trial Protocol skill with Claude". The connector is what gives Claude access to the NIH/NLM registry of 500,000+ clinical studies, while the skill is a separate resource, and that guide is the place to learn how to use it.